**Append-only code: two conditions before calling it done**

The three append-only habits are resending assistant turns exactly as returned, reusing one copy of `system` and `tools` per conversation, and adding updates as new messages at the end. Code that follows them needs no change for the Claude API's prefix check on returned thinking blocks, subject to two conditions. Nothing may rewrite its requests on the way to the API. And if the code uses the MCP connector, it must also pin each MCP server's tool list.